**I've just added Fireflies to Claude and I'm drawing a blank. What sorts of things are worth asking?**

The Fireflies connector listing in the Claude marketplace suggests several requests to try. Two of them concern a single meeting:

- "Catch me up on the standup I missed this morning."
- "Clip the part where the customer describes their onboarding problem."

Others reach across many calls:

- "What are the top objections across our sales calls this quarter? Give me a report."
- "Prepare me for tomorrow's call with Acme from our past meetings and Slack threads."
- "Go through this month's customer calls and list every feature request and who asked."

The suggestions range from a catch-up and a clip to a quarterly report, call preparation and a list of feature requests with who made them.